To save session space, the developer of a genealogy site keeps only the reference that Claude returns after the server submits login values, and discards the random strings that went with it.

Those strings are needed later. A pushed authorization request in Sign in with Claude (beta) changes how the values reach `auth.claude.com`: the back end posts them and the browser carries a `request_uri`. The rest of the flow still depends on what was stored at the time of the push:

- Step 2 checks the callback's `state` and `iss`.
- Step 3 sends the authorization code together with the code verifier and receives the ID token.
- Step 4 validates the ID token.

Steps 2 to 4 use the stored `state`, `nonce` and code verifier, so the back end saves all three in the user's session on each click, next to the `request_uri`.